The competitive-brief skill in Anthropic's product-management plugin gives two warnings about feature comparisons between a company's product and its competitors. The first concerns shelf life: such comparisons get stale fast, so they should be updated regularly. The second concerns honesty about the areas where competitors are ahead. In the skill's words, "A comparison that always shows you winning is not credible."